Half of a consultant's clients write to her in Slack, and the other half live in Teams and Outlook. Her daily roundup of unread messages in Claude Cowork shows only the first half, so she still checks the Microsoft apps herself. The missing piece is the Microsoft 365 connector. A connector lets Claude work directly with one of her tools, and this one lets Claude sweep Teams chats and Outlook threads so that the daily roundup covers the Microsoft side too. She connects Microsoft 365 alongside her other connectors and keeps control of its permissions and access. One limit applies: Claude can't save drafts in Teams, so the replies it writes for Teams messages stay in the Cowork chat.